**3-5 catalysts, 3-5 risks and a clear rating**

Between three and five key catalysts and between three and five key risks belong in a successful valuation analysis. So do a price target that can be defended, an unambiguous buy, hold or sell recommendation, and work that is transparent and can be audited. These items are part of the success criteria for Task 3 of initiating-coverage, an equity-research skill in Anthropic's anthropics/financial-services repository, where every output is staged for human sign-off.